**Letting Claude Code clean up more of `~/.claude`**

Tomás works on a laptop with a small drive. Browsing his home folder, he noticed leftover task files, shell snapshots and backups piling up from Claude Code, and he wrote a little script to delete them monthly.

Claude Code has its own cleanup: a retention sweep governed by the `cleanupPeriodDays` setting. Claude Code 2.1.117, released April 22, 2026, extended that sweep to three more directories:

```text
~/.claude/tasks/
~/.claude/shell-snapshots/
~/.claude/backups/
```

With that change, the folders his script targeted came under the built-in sweep, so he can manage them through `cleanupPeriodDays` instead. The extension also means that anything he wants to keep long term should be copied out of these three directories, including `~/.claude/backups/`. Running `claude --version` tells him whether his installation is 2.1.117 or newer.